**Timeline of a Zoom RTMS stream**

The Zoom plugin, a partner-built Claude plugin in the anthropics/knowledge-work-plugins GitHub repository, includes an RTMS lifecycle-flow document. It traces the full path from the start of a Zoom meeting, webinar or Video SDK session to media streaming. RTMS delivers that media to an app over WebSockets, and every message carries a numeric `msg_type`.

1. **Start.** The meeting, webinar or session begins, and Zoom notifies the app's server with a webhook.
2. **Signaling handshake.** The app connects to the signaling WebSocket and sends a handshake, `msg_type` 1.
3. **Signaling response.** A `msg_type` 2 reply arrives, and the app extracts the media server URL from it.
4. **Media handshake.** The app opens a second socket, the media WebSocket, and sends `msg_type` 3.
5. **Media response.** The media handshake is answered with `msg_type` 4.
6. **Client Ready.** The app sends `msg_type` 7. This message goes to the signaling socket, not to the media socket.
7. **Streaming.** Media data arrives. While it flows, the app has to respond to heartbeats, answering each `msg_type` 12 with a `msg_type` 13.
8. **Optional control.** During the stream the app may use three control-plane actions: `EVENT_SUBSCRIPTION`, `VIDEO_SUBSCRIPTION_REQ` and `STREAM_CLOSE_REQ`.
9. **Stop.** A `.rtms_stopped` event for the meeting, webinar or session marks the end. The app then closes its sockets and cleans up.